Every quarter, a property-management firm rotates the secrets of its tenant-messaging bot. After the bot moves to Claude Models on Google Cloud (Anthropic managed), the Anthropic-operated Claude API reached through a Google Cloud project, the developer looks for a way to generate a fresh key in the Claude Console and finds none.

This platform has no API keys, and the Claude Console can't create keys for this organization. The Python bot uses the beta `AnthropicGoogleCloud` client, which ignores `ANTHROPIC_API_KEY`, `ANTHROPIC_AUTH_TOKEN` and `ANTHROPIC_BASE_URL`, so updating those variables changes nothing for the bot. The client authenticates with a Google access token from Application Default Credentials, such as the attached service account on Google Cloud. That identity needs `roles/claude.user` on the project. The Claude key step can be dropped from the rotation checklist for this bot.